**One scope you can't get back**

There is an edit to a Linked billing app's permissions that has no undo. Linked billing is the Claude Platform beta in which your customers pay for your product's Claude usage through their own Claude organization. If the app's **Permissions** tab in the Claude Console still shows a deprecated scope in its list, taking that scope away is final. The scope in question is `org:billing_attribution`.